Before pointing a SPIFFE issuer at Anthropic's Workload Identity Federation, check which claims its tokens carry. The subject and audience can be relied on across implementations: `sub` holds the SPIFFE ID, and `aud` is supplied by the caller at fetch time. Anthropic needs two more, and spec conformance does not guarantee them, because the JWT-SVID spec (for SPIFFE's signed JSON Web Tokens) leaves them optional. The issuer must therefore be configured to include `iss` and `iat`.